An integration's tests may all have been run against Claude responses that contained no reasoning step, and the team may not yet have had the chance to rerun them. For that interval, preserving the conditions under which the code was built and verified is a valid choice. The allowance ends once retesting is possible. On the Messages API, and on models that permit it, the way to hold those conditions is to turn off thinking through `thinking.type`.